**I've seen that the Millentic connector can create and delete things. Does it have tools for anything else, like queries or access settings?**

Yes. The Millentic connector for Claude lists several tools beyond creation and deletion. Three have queries in their names: `construct_query`, `analyze_query_performance` and `compare_model_to_query`. Two name access configuration, `configure_form_access` and `configure_interface_access`, where an Interface is an internal app that Claude builds in Millentic. Forms also have `close_form`. Two tools begin with "add", namely `add_interface_asset` and `add_resources_to_workspace`, and the connector further includes `apply_source_replacement`. These nine sit alongside tools such as `create_dashboard` and `delete_report` in the connector's Claude marketplace listing.